Sending a managed `array<Byte>^` to a native function requires keeping the .NET garbage collector from moving the array during the call. In the Zoom plugin's Windows Video SDK guide, the C++/CLI method exits at once if the array is null or has zero length; otherwise it pins the first element and supplies the pointer along with `data->Length`. No explicit unpin is written, because the pin is released on leaving scope. The type that does this is `pin_ptr<Byte>`.

```cpp
if (data == nullptr || data->Length == 0) return;

pin_ptr<Byte> pinned = &data[0];
unsigned char* nativePtr = pinned;
m_pNative->sendData(nativePtr, data->Length);
```